An infrastructure lead is tired of reasoning about local and remote Model Context Protocol (MCP) connections as two separate worlds. He has years of web operations experience to offer and wants to find the people working to bring the two together.

His concern matches HTTP-Native Transport Unification and Hardening, the second priority area on the MCP roadmap last updated 2026-11-16. Its goal is one transport model, with standard HTTP practice on top of it. Core Maintainers Kurtis Van Gent and Nick Cooper are responsible for the area, and anyone interested in contributing can reach them on Discord. The prioritized deliverables for the period, HTTP over stdio and caching, both belong to the Transports Working Group, so that is the group to approach with a proposal. The roadmap reflects current thinking rather than firm commitments.